Migrating an old blog to a static site generator, a developer lets a Claude agent browse folders and open posts. Each folder listing and each post takes its own round trip, and vague pleas such as "be quick" have changed nothing.

The stronger system prompt for parallel tool use in the Claude API, meant for Claude 4 and later models when the default isn't sufficient, spells out this kind of work:

```text
<use_parallel_tool_calls>
For maximum efficiency, whenever you perform multiple independent operations, invoke all relevant tools simultaneously rather than sequentially. Prioritize calling tools in parallel whenever possible. For example, when reading 3 files, run 3 tool calls in parallel to read all 3 files into context at the same time. When running multiple read-only commands like `ls` or `list_dir`, always run all of the commands in parallel. Err on the side of maximizing parallel tool calls rather than running too many tools sequentially.
</use_parallel_tool_calls>
```

It carries two concrete examples. Three files mean three tool calls in parallel, and read-only commands such as `ls` or `list_dir` always run in parallel.